Code Review in Claude Code honors three kinds of instruction from the root `REVIEW.md` when it reads the copy on a protected default branch:

- Lowering a finding's severity
- Excluding paths, files, or classes of issue
- Capping nit comments

`REVIEW.md` is the repository's file of review-only instructions. A nit cap in it can be a single sentence:

```markdown
# Review instructions

Report at most five Nits per review.
```